Inside an event-ticketing product, every venue's request to Claude on Amazon Bedrock is tagged with a venue name in the vendor's own logs. That home-made tagging helps the vendor debug, but the team wants Anthropic itself to be able to tell venues apart, so that an issue at one venue is handled separately from the others.

On an Enterprise Frontier Safeguards (EFS) platform, meaning a company that serves Claude to its own end customers through Bedrock, the user profile does this job: it identifies an end customer to Anthropic. The vendor gives each venue that uses EFS its own Bedrock project in the vendor's AWS account and links it to a separate user profile in the vendor's Anthropic organization. With one project and one profile per venue, Anthropic can isolate an issue with a single end customer from the rest.